A university lab manager is handing a shared workstation to a new graduate student and wants the assistant on it back to a blank state. He knows that it stores things locally but isn't sure which folders count.

The lab runs Claude Desktop on third-party (3P). A full reset of its state includes deleting two locations: the application-data directory and the `~/Claude/` user-files folder. Windows and macOS each add further folders, and some data, such as Code session transcripts in `~/.claude/projects/`, stays unless it's removed separately.

He should check two things first. Apart from SSH remote sessions and any export or copy, the departing student's conversation history exists only on this workstation, so the deletion can't be undone. And if anyone also runs standard Claude Desktop there, `~/Claude/` holds that mode's files too, and deleting the folder removes them.